# Worked example: two MCP subscriptions on one STDIO channel

This example follows SEP-2575 ("Make MCP Stateless"), a Final Standards Track proposal for the Model Context Protocol (MCP) created 2025-06-18. It is kept as a historical record, and the current MCP specification is the authority on requirements.

A client talks to a server over STDIO, where all messages share one bidirectional channel. It wants to hear about tools-list changes and about updates to one resource. SEP-2575 says a client MAY hold several `subscriptions/listen` subscriptions at once, so it opens two.

1. The client sends a `SubscriptionsListenRequest` with JSON-RPC request ID `"a"` and `toolsListChanged: true`. On STDIO it can send this request at any time.
2. It sends a second request with ID `"b"` and a `resourceSubscriptions` list. The two request IDs now identify the two subscriptions.
3. The server MUST acknowledge each request with a `SubscriptionsAcknowledgedNotification`.
4. The tool list changes, and this message arrives:

```json
{
  "jsonrpc": "2.0",
  "method": "notifications/tools/list_changed",
  "params": {
    "_meta": {
      "io.modelcontextprotocol/subscriptionId": "a"
    }
  }
}
```

Every notification delivered as part of an active subscription MUST carry that `_meta` key. The client reads `"a"` and routes the message to its tools handler.

5. The client no longer needs resource updates. STDIO has no per-request stream to close, so it sends `notifications/cancelled` referencing request ID `"b"`, and the server MUST stop sending notifications for that subscription. An HTTP client would close the subscription's SSE response stream instead.
6. The server process crashes and restarts. Because the connection was terminated, the client MUST re-send `SubscriptionsListenRequest` to get its tools-list subscription back.